**Q: Our MCP maintainer group would prefer to talk somewhere other than Discord. Allowed?**

Yes, with a condition. Technical governance for the Model Context Protocol runs through a Discord server shared by all maintainers, at https://discord.gg/modelcontextprotocol. Each maintainer group may pick additional communication channels on top of that.

The condition concerns the record. Every decision, along with the discussion that supports it, must be recorded and made transparently available on the Discord server. If your group settles a question in another channel, both the outcome and the discussion behind it still have to appear on Discord. The extra channels add to the shared server and do not replace it as the place where decisions can be found.